`-v` is the short form of `--verbose` for `ant beta:sessions connect` (`ant` CLI 1.32.0 or later). Either spelling opens the terminal view of a Claude Managed Agents session with detail already showing, meaning tool inputs and results, token usage, and status events:

```bash
ant beta:sessions connect sesn_011CZkZAtmR3yMPDzynEDxu7 -v
```

Inside the view, Ctrl+O is the toggle for the same detail, revealing it when hidden and hiding it when shown.